Before approving an automated reviewer for his team's merge queue, a security engineer named Dmitri asks what secrets sit near contributors' code, since the queue's branch holds the pull request's changes.

The queue job of the pull request review crew, the `pr-review-crew` quickstart in anthropics/claude-quickstarts, checks out only the default branch. It holds no model key and runs none of the pull request's code.

Dmitri's team also wants the hard gate, the option where `gate.yml` moves the check `review-crew / people` from GitHub Actions to the team's own GitHub App. In that setup, `gate.yml` has a queue job that answers for the check using the App. It runs after the regular queue job's run, from the default branch, so the App's key never reaches the queue's branch.